**The Claude for Nonprofits plugin**

The Claude for Nonprofits plugin is Anthropic's plugin that brings new skills to every verified nonprofit organization. It takes on operational work that stretches small teams, across three areas: fundraising, marketing, and hiring. Anthropic introduced the plugin in an item titled "Expanding Claude for Nonprofits," listed under the Nonprofit heading of the Claude Resources page.